**Managing Zoom users via the REST API: do I need admin-level permissions for a lot of it? I assume so.**

Yes, your assumption holds. Scopes are the permissions that a Zoom app is granted, and the partner-built Zoom plugin in Anthropic's knowledge-work-plugins repository warns about them in its rest-api user management doc: "Admin-only scopes needed for many user operations." The wording is "many", so the warning doesn't claim that every operation needs them, and the doc doesn't list which ones do. The tasks it covers are listing, creating, updating, and deactivating or deleting users. For choosing the auth model, scopes and redirect flow of a Zoom app, the plugin offers the `/setup-zoom-oauth` workflow.